**Can the assistant spend money without asking?**

A person who connects a wallet may wonder whether purchases could go through unnoticed. With Stripe's wallet, Link, no payment can be made until the person approves the maximum amount inside the Link app. On top of that limit, Claude Duet is designed to ask first each time it wants to buy something. This applies to Claude Duet's research preview, offered to US users on Pro and Max plans who have a US payment method.